Farmers reading tractor repair steps on their phones keep asking for the instructions to finish appearing sooner. The founder of the app asks her developer two things: which Claude models can write faster, and how settled that option is.

The option is fast mode, a faster inference configuration of the same model with up to 2.5x higher output tokens per second, at premium pricing. It carries two statuses across five models. Claude Fable 5.2, Claude Mythos 5.2, Claude Opus 5.6 and Claude Opus 5.5 are available on the platforms that list them. Claude Opus 5 is in research preview.

The developer should check model and platform together, because none of the five is listed everywhere. Claude Opus 5.6 appears only on the two Google Cloud platforms, Claude Opus 5 only on the Claude API, and Microsoft Foundry (hosted on Azure) lists only Claude Opus 5.5.